Zero is not an accepted truncation size when reading a session transcript from the Claude Platform Compliance API; sending `0` yields HTTP 400 with type `invalid_request_error`. The valid choices are a byte count greater than zero or `-1` for the server maximum. This holds on both `GET /v1/compliance/apps/sessions/local/{session_id}/messages` and `GET /v1/compliance/apps/sessions/remote/{session_id}/messages`, and it applies separately to the parameters `tool_use_input_max_bytes` and `tool_result_max_bytes`.